**Briefing: measuring and governing CLAUDE.md and skills**

For engineering leads adopting Anthropic's AI-native SDLC playbook (Louis Claxton, August 21, 2026). The playbook gives each practice a leading indicator and a lagging indicator. This briefing covers CLAUDE.md, the file of team context that Claude Code reads at session start, and skills, the folders of instructions that encode an organization's policies.

**CLAUDE.md**

- Leading: the frequency with which Claude repeats a mistake the file should have caught. Corrections to the file should be tracked in git history.
- Lagging: how long a new member of the team takes to get a first PR merged, taken from PR history.

That git record exists because the playbook has teams check CLAUDE.md in at the repo root. One version serves everyone, code owners approve changes in PR review, and the instructions the agent works to can be reviewed and audited.

**Skills**

- Leading: the time between the policy owner approving a policy change and the updated skill merging, taken from the PR on the skill folder.
- Lagging: PR review findings that cite the policy. These should fall towards zero once the skill applies the policy while code is written.

**When the findings do not fall**

The playbook names two explanations: the skill isn't triggering, or its text has drifted from the official policy. Two of its setup steps bear on these cases. Triggering is tested by asking Claude to do the relevant task in different ways and confirming that the skill loads every time. Policy changes are handled by changing the skill and getting the policy owner's sign-off, after which engineers automatically pick up the new version in their next session.